To give key instructions the best chance of being followed in a long prompt for Claude, place them at the start and at the end of the context. Assuming that everything between those two points will be weighted equally is a mistake, since large language models tend to miss what is buried in the middle. This placement is the basic practical defense against context degradation, the phenomenon in which supplying more context makes a model's answers worse.